Deciding on a tool call and executing it can happen in different places in Claude Managed Agents (beta). In one arrangement, Claude picks the next tool while running at Anthropic, and a program on your machines performs the bash or file operation and returns the result. That program, which is also able to serve custom tools, is the worker, and the arrangement is named a self-hosted sandbox.